**Q: Clutch in Claude is only useful for finding marketing agencies, right? We need a software developer.**

No, it covers more than marketing. According to the Clutch.co listing in the Claude marketplace, Clutch helps users find, compare, and hire agencies and consultants, and the companies and reviews it gives access to span "marketing, development, design, IT services, and more." Development is named directly, so your search falls within the fields Clutch claims to cover. The phrase "and more" signals that those four fields are not the full range, although the listing does not name the others. Consultants are included alongside agencies.